**Which Claude Code version names sleep in MCP timeouts**

Claude Code now points to sleep or a clock change when an MCP (Model Context Protocol) server connection times out and the system clock jumped forward during the attempt. Earlier releases gave no such hint and displayed an ordinary timeout, for example `MCP server "<name>" connection timed out after <N>ms`. That older wording was what users saw in this case on any version before v2.1.307.